# Troubleshooting: some Claude Code sessions still send telemetry after the policy was set

**Symptom.** An administrator added `DISABLE_TELEMETRY` to the organization's Claude Code policy, yet sessions on some developers' machines keep sending operational telemetry to Anthropic.

**First question.** Where was the variable delivered? If it exists only in server-managed settings, meaning policy delivered from the claude.ai console or a gateway, that is the likely cause.

**Why it happens.** Not every Claude Code session picks up server-managed settings. A session that skips them never receives the variable from that channel. One case is a developer who sets a custom `ANTHROPIC_BASE_URL` in their shell or in their user settings. Changing the base URL does not silence telemetry by itself: for sessions on the Anthropic API, telemetry is on by default for a direct connection, for a connection through an LLM gateway, and for a custom `ANTHROPIC_BASE_URL` alike. Such a session can therefore miss the policy and continue reporting.

**Fix.** Deliver the same variable a second way, through MDM (mobile device management) or a `managed-settings.json` file on each machine. It belongs in the `env` block of managed settings, which removes any dependence on what developers configure in their own shells:

```json
{
  "env": {
    "DISABLE_TELEMETRY": "1"
  }
}
```

**Check.** For the file route, run `/status` inside Claude Code on an affected machine. When the file applies, the output includes `Setting sources: Enterprise managed settings (file)`.